To stop a pull request from merging when a Claude Security scan fails in GitHub Actions, a repository has to mark the scan job as a required status check, since a failing job that is not required leaves the merge open. A `pass` verdict satisfies the check, and so does a `skipped` run that passes with no verdict; any other outcome fails it. In the sample workflow of the Claude Security plugin for Claude Code, the job to require is the first one, named `claude-security`.